What is left to fill in after Terraform generates configuration for imported Anthropic resources? It depends on the resource. A secret for a deployment's GitHub repository can't be imported by the Anthropic Terraform provider, so you enter it in the write-only `_wo` arguments. The files that make up a skill can't be imported either, and their place is the skill's `file` blocks. An agent's MCP server URLs are sensitive and therefore generated as `null`, and you supply them in `mcp_servers`.